Building, managing, and optimizing a website with context, control, and governance is the benefit that one Claude Marketplace listing claims for pairing Claude with its website platform. The mechanism is an MCP server, a connection through which Claude acts directly in the user's site. Both the server and the listing belong to Webflow, the platform that holds the site.